**ap-processor never initiates a payment**

The ap-processor skill in Anthropic's Small Business plugin stages bills and proposes payments, and its role ends there. Its Payment Run reference states in bold, "No payment is ever initiated here." The owner executes each payment in their bank or ledger. The instruction holds even where a connector, a link to one of the owner's tools, technically allows a payment to be started. The skill's stated view is that this boundary "is worth more than the two minutes it saves."